Fetching an organization's spend limits from a shell takes one curl command with no request body:

```bash
curl https://api.anthropic.com/v1/organizations/spend_limits -H 'anthropic-version: 2026-10-21' -H 'anthropic-beta: spend-limit-reads-2026-09-26' -H "Authorization: Bearer $ANTHROPIC_API_KEY"
```

The key in `$ANTHROPIC_API_KEY` goes in the `Authorization` header after `Bearer`, and `spend-limit-reads-2026-09-26` is mandatory because the operation is in beta. For a Claude Console organization, the listing is an early access preview requested from the Anthropic account team. This request is the Claude API's List Spend Limits call.